**Reading `workers_polling=1`**

Output of `workers_polling=1`, or any larger number, tells you that a worker process is connected to the queue of a Claude Managed Agents self-hosted environment (beta). You obtain the figure away from the worker host, on your own machine, where the Python client authenticates with your Claude API key rather than the worker's environment key:

```python
stats = client.beta.environments.work.stats(environment_id)
print(f"workers_polling={stats.workers_polling}")
```

The method supplying those queue stats is `client.beta.environments.work.stats`.